Account-scoped actions on Claude Platform on AWS, of which `aws-external-anthropic:ListWorkspaces` is one, ignore workspace ARNs in IAM policies: specifying such an ARN on them has no effect. The action is therefore kept apart from workspace-scoped grants and placed in an Allow statement whose resource is the wildcard.

```json
{
  "Effect": "Allow",
  "Action": ["aws-external-anthropic:ListWorkspaces", "sts:TagGetWebIdentityToken"],
  "Resource": "*"
}
```

Here it shares the statement with an STS action that is also granted on `"*"`.